**Is there a standard recipe for picking up a Claude Managed Agents session that's already running, without replaying output my Go client printed earlier?**

Yes: list first, then tail. A session (one run of an agent) reports its activity as events, and each event has an ID. When reconnecting mid-session with the Anthropic Go SDK, open the live stream with `client.Beta.Sessions.Events.StreamEvents`, then page through past events with `client.Beta.Sessions.Events.ListAutoPaging` and record their IDs. After that, read live events from the stream and skip every one whose ID already appeared in the history. The listing isn't only for deduplication: a tool call in the history that is paused on `ask`, with no confirmation and no result, still needs your allow or deny.